Marcus does DevOps work and has a Claude Code plugin whose bundled MCP server won't come up. He wants the error the server printed while starting, so he launches Claude Code with `--debug` and watches the terminal. Nothing extra scrolls by, and he concludes the flag is broken.

The flag works, but `--debug` doesn't print to the terminal. Claude Code writes the debug output to a log file named after the session. Marcus starts Claude Code this way:

```shell
claude --debug
```

He then opens the log at `~/.claude/debug/<session-id>.txt` and finds the server's startup error there. One exception applies: if a connection to a plugin's stdio server failed less than 15 minutes earlier, Claude Code doesn't start the server, so he would first select **Reconnect** from the server's menu in `/mcp`.